**It's a one-word rename of a custom `wait` tool inside a `tool_addition` block. Surely that's free?**

It has costs once the message has gone out. The block lives in a `system` message, so renaming the tool, or removing the block, edits that message. If you already sent it to the Messages API, the prompt cache is invalidated from that point in the conversation onward, and thinking blocks that come later can fail the prefix check.

Message threads add a step: you apply this fix by replaying the conversation in a new create request. The edit is still required if the custom tool displaced the wait tool while `messages` hold running or late results.